A demand generation manager wants everyone who showed a particular buying signal placed into a sequence, but he wants to see who is included before anything happens. The `contact-actions` skill in the Common Room plugin works in that order. He says "Put everyone who [signal] into [sequence]."

First it builds an audience from named contacts, a segment, a filter or a signal, adds exclusions, and previews the count and a sample. Then, with one approval, it enrolls the contacts in a sequence or campaign, adds them to a call list, or exports them to the CRM. Finally it reports results per contact, with fixes for failures; he can ask "did that go through."

Sequence enrollment, call lists and CRM export need a workspace admin to enable them under Settings → OAuth clients → Allowed actions.